The failure-handling line for dynamic workflows in Claude Managed Agents (beta) goes in the agent's `system` prompt:

```text
One agent failing must not fail the run. List a contract whose agent failed as not covered.
```

Because the agent writes the workflow from its prompt, the line asks for a workflow that carries on when a single agent fails and reports which item was left out. The noun changes with the domain: a repository scanner would name files, and a research agent would name sources.